**Q: If someone reports abusive behavior in the MCP Discord or on GitHub Discussions, who picks it up, and what do they do with it?**

Community Moderators are the first stop. Under SEP-2148 (MCP Contributor Ladder, created 2026-01-15), these moderators handle Code of Conduct incident reports for the Model Context Protocol project, including initial triage and response. Serious or complex incidents are escalated to Core Maintainers, and the escalation timeline for a Code of Conduct violation is immediate.

Moderators also monitor community channels such as Discord and GitHub Discussions for adherence to the Code of Conduct, and they coordinate with one another so that enforcement stays consistent. They document their moderation actions while keeping incident details confidential. A moderator who is personally involved in an incident must recuse, and Core Maintainers then handle it directly.